Before a draft list of diagnosis codes becomes a claim, each entry faces three questions. Was the condition evaluated, managed or treated at this visit, according to the note? Does the code's specificity equal what the note documents? Is it the sole code for that diagnosis, carried to full billable length and drawn from a lookup result? Failing any one removes the code, and a pair describing one diagnosis is cut to a single code. Claude is assigned this review as Step 4, the final check, of the icd10-cm-skill in anthropics/healthcare.